**Two ways to run a measured latency project on the Claude API**

Latency is the time a model takes to process a prompt and generate its output. Cutting it is easy if the answers are allowed to get worse, so a useful method measures speed and quality together. Anthropic offers two resources that work this way, and the choice between them depends on what you want to examine.

*Choose the Claude Cookbook notebook when you want to learn the method.* "Latency optimization on the Claude API" is a runnable notebook at https://platform.claude.com/cookbook/latency-optimization-latency-optimization. It builds a latency eval (a test that measures response time) for a sample agent. Techniques are applied to that agent one at a time, and the notebook checks that output quality stays above a threshold. Because the subject is a sample agent, you can follow the procedure before touching your own code.

*Choose the Claude API skill when you want to examine your own application.* The skill supplies a command that you run in Claude Code:

```
/claude-api latency-optimize
```

The command measures where your application waits for the Claude API. It also tests changes that shorten the wait without lowering output quality.

The two fit together in sequence. A developer new to latency work can step through the notebook to see how a single change is judged against a quality bar, then open Claude Code and run the command to locate the waits in a real application.

One ordering rule applies before either option. First engineer a prompt that works well with no model or prompt constraints, and try latency reduction afterward. Optimizing prematurely can keep you from discovering what top performance looks like.